**Q: I've sat through plenty of online courses that left me with nothing but notes. If I take the Claude Academy one for scientists, do I end up with anything I can keep using in the lab?**

Yes. Learners in AI Fluency for Scientists (beta) build three things during the course.

The first is a workspace where Claude already knows your research, so you stop explaining it. The second is an agent that finds the new papers in your field and reports to you every week. The third is a benchmark of five tasks that shows whether a new model is better at your work.

Most of the course's 40 lessons are hands-on exercises in Claude, each lasting 2 to 7 minutes.